**Q: We show users an estimated prompt size before they hit Send. Do I need a second, cleaned-up copy of the payload for that estimate now that we use Linked billing?**

Not because of `billing_policy`. Linked billing (in beta on the Claude API) uses that field to mark who pays for a request: your organization or the customer's linked Claude organization. You can leave it in place when you call the token counting endpoint, `/v1/messages/count_tokens`, which ignores it.

The part to check is the header. The endpoint accepts `billing_policy` when the request carries the `user-profiles-billing-2026-10-01` beta header, so attach that header to your estimate call just as you do on the Messages API call that follows it.